When Anthropic has verified a developer's identity, the Claude marketplace shows that developer's plugins with the Verified tier. Among the plugins listed under Finance, APIs and Finances, one that holds this tier is the payments and accounting reporting plugin from Windsor.ai, called Windsor.ai for Finance.